**`banner` and `organizationAnnouncement` in Claude Desktop on 3P**

The `banner` key in Claude Desktop on third-party (3P) puts a notice across the top of the app window and needs no program installed. The `organizationAnnouncement` key shows a message that each user can close, either on the start screen or in a dialog. Both are separate from the status line, which is one line of organization text above the message box, printed by a program that an administrator installs on the user's device.